One million tokens is the context window of almost every Claude model available on Microsoft Foundry. When an input is longer than 200k tokens, the thing to verify is that the deployment is not running one of the two exceptions, which both have a window of 200k tokens. Those exceptions are Claude Haiku 4.5 (`claude-haiku-4-5`) and Claude Opus 4.5 (`claude-opus-4-5`), the latter of which is deprecated.